No data should reach an unauthorized party from a Model Context Protocol (MCP) server, and the 2026-07-28 authorization specification obliges servers to take every necessary step toward that result. Order matters here: processing of a request begins only after the server has confirmed that the access token was issued for this particular MCP server. That up-front check, required at the MUST level, is access token validation.